**My `Send` of an "allow" confirmation returned fine. Isn't that enough to start the custom tool in Claude Managed Agents?**

It isn't, because a confirmation that is still queued can be dropped. In the C# SDK (beta, `client.Beta`), park the approved call in a dictionary keyed by call ID. Run it when the event stream echoes a `BetaManagedAgentsUserToolConfirmationEvent` whose `ProcessedAt` is non-null and whose `Result` is `"allow"`. Below, `Run` is your helper that executes the tool and sends its result:

```csharp
Dictionary<string, BetaManagedAgentsAgentCustomToolUseEvent> approved = [];

// On approval, before sending the confirmation:
approved[call.ID] = call;

// In the switch on e.Value:
case BetaManagedAgentsUserToolConfirmationEvent echo when echo.ProcessedAt != null:
    if (approved.Remove(echo.ToolUseID, out var confirmed) && echo.Result == "allow") await Run(confirmed);
    break;
```

Drop the entry without running it if a result for that call arrives first.